A data engineer stores raw JSON responses from several API calls in one log table. Months later he finds a row containing a user ID and a Workspace ID, and he wants a dependable hint about what kind of record it is.

The `type` field gives that hint. In the example response of the Claude API's Get Workspace Member endpoint, which fetches one user's membership in one Workspace, `type` has the value `"workspace_member"`:

```json
{
  "type": "workspace_member",
  "user_id": "user_01WxYzAbCdEfGhJkMnPqRsTu",
  "workspace_id": "wrkspc_01AbCdEfGhJkLmNpQrStUvWx",
  "workspace_role": "workspace_admin"
}
```

The string is lowercase with an underscore, whereas the object's name is written `WorkspaceMember`. When he labels rows saved from Get Workspace Member calls, the value to match is `workspace_member`.